A DevOps engineer on Linux uses `Bash` permission rules and a hook to watch which directories Claude searches. That works because, on macOS, Linux, and WSL, Claude Code normally omits its Glob tool (file names) and Grep tool (file contents), and Claude searches with `find` and `grep` through Bash. Her team is now switching on Code Mode, and she wants to know whether her checks still cover everything.

They need extending. In Code Mode, the code Claude writes is able to call Glob and Grep by default, and those calls aren't `Bash` calls. Her existing rules and hooks target `Bash`, so she should add matching checks for `Glob` and for `Grep`. Covering only one of the two leaves the other unchecked.